A change to a Smart Report's name leaves an entry in the Compliance API activity feed. Either an organization admin made the change, or it came from the member who ran the report as a delegate, with permission to run reports on a limited scope only. The entry points to the affected report with a `report_id` such as "insr_01HX...". Its object is ClaudeInsightsReportRenamed, with the `type` `claude_insights_report_renamed`.